**Q: To warn my Claude agent that it has one call left, I edit the system prompt at the top. Fine with prompt caching?**

No. Rewriting earlier content means the cached prefix stops matching. Place this last-call message (the notice that the model's next call is its last) the way you would place an elapsed-time clock, leaving earlier content untouched.

There are two placements. One is a new message, preferably a mid-conversation system message where the model accepts one. The other is the in-message form, where the notice goes at the end of each of that turn's tool results.

Check the migration notes for the Claude model you run first: some models read harness text inside or straight after a tool result as a possible prompt injection.